A marina's berth-booking backend accepts connections from `160.79.104.0/21` so that Anthropic's webhooks can reach it. When the team adds a feature that calls the Claude API, a developer notices that the API range `160.79.104.0/23` falls inside that larger block and skips the firewall ticket. The calls are then blocked, because the marina's network restricts outgoing traffic.

The overlap is intentional. Anthropic's inbound range `160.79.104.0/23`, which your network connects to, is part of its outbound range `160.79.104.0/21`, which Anthropic connects from. A firewall rule written for one direction still doesn't cover the other.

The backend needs two sets of rules. Incoming rules admit Anthropic's outbound IPv4 ranges, `160.79.104.0/21` and `153.61.208.0/20`. Separate outgoing rules permit connections to the inbound IPv4 ranges, `160.79.104.0/23` and `153.61.224.0/22`.